An operations manager is drafting a one-page handout for the firm's advisors and needs the complete list of commands they can run, with a few words on each.

Anthropic's Claude for Financial Advisors plugin has eight skills, each a ready-to-run workflow for Claude Cowork:

- `/onboarding` handles guided first-run setup.
- `/pre-meeting` builds a client review prep document.
- `/post-meeting` turns a meeting transcript or artifact into a CRM note, action items and opportunities.
- `/compliance` pre-checks client-facing material.
- `/prospect-intake` normalizes a prospect's statements.
- `/portfolio-rebalance-review` reviews performance and drift and drafts a rebalance plan.
- `/alts-brief` covers a household's alternative investments.
- `/estate-and-tax-brief` cross-checks the estate plan and looks back at the prior tax year.

Those eight names are the whole list for the handout.